`modernize-verify`, a command of the code-modernization plugin for Claude Code, re-runs each module's tests from clean. Claude first deletes the module's build output and runner caches, or uses the stack's clean command when it works offline:

```
target/  build/  bin/  obj/  __pycache__/  .pytest_cache/  .jqwik-database
```

It then runs the full test suite. For a same-stack uplift the command to run is the one recorded in `BASELINE.md`, and for Maven Claude also adds `-Dmaven.test.failure.ignore=true`.